**Q: What stops a sandboxed client from hiding traffic from srt-proxy's decider, say inside an encrypted tunnel or behind an oddly written hostname?**

Three rules in srt-proxy, the standalone proxy of Anthropic's Sandbox Runtime, address this. The decider is the separate process that approves requests.

First, there are no opaque tunnels. Every CONNECT is TLS-terminated, so the decider sees every request. Second, names are pinned: the Host header and the TLS server name must both name the CONNECT target. Third, spellings are refused rather than normalized. The proxy does not clean up non-ASCII hosts or unusual request targets, and it refuses them before the decider is asked.